Reproducing a project's folder layout in a Claude Managed Agents (beta) sandbox requires no separate step to make the folders. A developer writes the nested location into each file's `mount_path`, and the platform creates whichever parent directories that path needs. In the Python example below, `/src` comes into being under `/mnt/session/uploads/` as part of mounting the second file:

```python
resources = [
    {"type": "file", "file_id": "file_def456", "mount_path": "/config.json"},
    {"type": "file", "file_id": "file_ghi789", "mount_path": "/src/main.py"},
]
```